An automatic action in a Cowork plugin can be driven by an LLM (prompt-based) or by a deterministic script (command-based), and the user is asked to choose. The user also says what the action should do, whether that is to validate, block, modify or add context, and which events set it off, for example PreToolUse, PostToolUse, Stop or SessionStart. These are the questions on hooks that Claude is told to ask in Phase 3 of the create-cowork-plugin skill in Anthropic's knowledge-work-plugins repository.